A design agency works with freelancers as Slack guests and shares some channels with clients. The operations manager wants to see how each new agent was set up to behave in those mixed channels, without messaging every team.

The `guest_policy` field answers this. It appears on the `ccr_agent_created` activity, recorded in the Claude API's compliance activity feed (`GET /v1/compliance/activities`) when a Claude Code agent is created. It says whether the agent responds in Slack channels that include guest users and in Slack Connect channels shared with other organizations. The values are "allow", "restrict" and "channel", where "channel" means the agent responds using only that channel's own content and configuration.

For the client channels, one limit matters: in Slack Connect channels, "allow" gives at most "channel" access. A missing `guest_policy` means the agent inherits the default policy.